Dana is a freelance assistant who looks after an online stationery store. Her week includes assembling a new notebook-and-pen set, working through many product versions at once, calling off a mistaken purchase and adding a delivery location. Before adding the Subbly plugin from the Claude marketplace, she checks its tool list against those jobs.

Subbly is an ecommerce platform, and its plugin includes four batch tools, named for groups of bundle items, collection items, order shipping items and variants:

```
batch_bundle_items
batch_collection_items
batch_order_shipping_items
batch_variants
```

Alongside them are four more tools:

```
cancel_order
change_customer_balance
create_address
create_bundle
```

By name, `create_bundle` lines up with the new set, a bundle being products grouped together, and `batch_variants` with the many product versions. The mistaken purchase points to `cancel_order` and the delivery location to `create_address`. If a customer's balance needed adjusting, the Subbly plugin also lists `change_customer_balance`.